**Someone left our team last month and was removed from the organization. I assume their user ID is useless for looking up their plugins now?**

It is still accepted. The Claude API's List Plugins endpoint, `GET /v1/organizations/plugins`, has an optional `owner_user_id` query parameter that narrows results to Plugins in one member's personal plugin marketplaces, and a removed member's ID is a valid value. The ID carries the `user_` prefix:

```bash
curl "https://api.anthropic.com/v1/organizations/plugins?owner_user_id=user_01WxYzAbCdEfGhJkMnPqRsTu" \
    -H 'anthropic-version: 2026-10-21' \
    -H "Authorization: Bearer $ANTHROPIC_API_KEY"
```

The same filter works for current members. The Plugins API is restricted to Claude Enterprise organizations, and organizations with HIPAA readiness enabled or on Claude Platform (Claude Console) can't call it.